# Reading the Zoom Virtual Agent Android Samples: Questions and Answers

These questions are answered from the Android reference map in the virtual-agent skill of the Zoom plugin, a partner-built Claude plugin for Zoom integrations kept in Anthropic's knowledge-work-plugins repository. The map's findings come under the heading "Observed Sample Patterns", so each answer describes what was seen in the Zoom Virtual Agent Android samples. The term "bridge" refers here to the connection between the JavaScript side and the native Android side of the integration.

**Which side produces a `support_handoff` event, and which side receives it?**
In the observed samples, the event originates in JavaScript and is consumed in the native layer. The map's own wording is that these events "are emitted from JS and consumed in native layer." It also lists Zoom's page on JavaScript events, at https://developers.zoom.us/docs/virtual-agent/android/javascript-events/, among the core docs.

**Where does command routing across the bridge happen?**
The map identifies JSON payloads for `commonHandler` as the center of bridge command routing in the samples. Two identifiers therefore appear in its observations with different roles: `commonHandler` is tied to the routing of commands, and `support_handoff` is the name of an event.

**Does a Kotlin sample use a different bridge from a Java sample?**
According to the map, it does not. Kotlin and Java implementations were observed to share one bridge contract, so a developer who has studied the contract in the Java sample will find the same contract in the Kotlin one.

**What other documentation does the map list?**
Besides JavaScript events, it links Zoom's Android pages for getting started, integration scenarios and resources.